While auditing laptops with `ssh -G`, Lucia finds two untidy `proxycommand` lines. One is `ssh -W %h:%p <host>` with extra `-q` and `-J` options. The other launches a vendor's tunnel program. She wonders which of them matter for Claude Desktop.

Claude Desktop 3.1623.0 or later checks jump hosts (bastions) against `sshHostAllowlist`, the list of hosts allowed for SSH remote sessions. A `proxycommand` line written as `ssh -W %h:%p <host>` still counts with any of the options `-l`, `-p`, `-J`, `-q`, `-v`, `-N`, `-T`, `-x`, or `-a`. The hosts after `-J` are jump hosts too, so the first line gives Lucia both the main host and the `-J` hosts to look up and list, or connecting fails.

The second line runs a program other than `ssh`, so she adds nothing for it. Users can start sessions on any host that she lists.